**Q: I've built custom tools for Claude before. For web fetch, where do I write the handler that downloads the page and sends back the `tool_result`?**

You don't write one. Web fetch is a server tool, which means the Claude API does the work itself: it fetches the content during the request and inserts the results into the conversation. You run nothing and return no `tool_result` for the fetch. Adding `web_fetch` to the `tools` array of your Messages API request is what enables it. The timing changes in one case: if Claude calls web fetch in the same group of parallel tool calls as one of your client tools, the fetch waits until you send back the client tool's results.